# Choosing a Salesforce Write Method by Volume

How many records you need to write decides which Salesforce REST endpoint fits. This guide draws on the API reference in the salesforce-api skill of Anthropic's claude-tag-plugins repository.

**One record, new or with a known Salesforce ID.** Use the sObject endpoints. `POST /sobjects/{type}` takes a field map and returns `{id, success, errors}`. `PATCH /sobjects/{type}/{id}` updates and returns `204 No Content`. `DELETE` on the same path also returns `204`, and it only soft-deletes: the record sits in the recycle bin for roughly 15 days.

**One record identified by an external ID.** `PATCH /sobjects/{type}/{extField}/{extValue}` upserts. Expect `201` for a new record or `200` for an update, with `"created"` in the body. A `300` with matching records means the external ID is not unique. Add `?updateOnly=true` when creation must never happen.

**Up to 200 records.** Use Collections at `/composite/sobjects`, where types may be mixed through `attributes.type`. `POST` creates, and `PATCH` updates provided each record has an `Id`. Put `allOrNone` in the body for those two methods and in the query string for `DELETE`. For upserts by external ID, call `PATCH /composite/sobjects/{type}/{extField}`, also limited to 200 records.

**Tens of thousands to millions of rows.** Use Bulk API 2.0, which is asynchronous. Create a job with `POST /jobs/ingest`, choosing `insert`, `update`, `upsert`, `delete` or `hardDelete` as the `operation`. Upload CSV with `PUT /jobs/ingest/{jobId}/batches` and `Content-Type: text/csv`, then `PATCH /jobs/ingest/{jobId}` with `{state:"UploadComplete"}`, or `{state:"Aborted"}` to cancel. Poll `GET /jobs/ingest/{jobId}` for `JobComplete`, `Failed` or `InProgress`, and collect `/successfulResults`, `/failedResults` and `/unprocessedrecords`.